**Q: Are Claude Enterprise seats cheaper if we buy self-serve instead of going through sales? And since it's "per month," can we pay monthly?**

The seat price doesn't depend on how you buy. All usage-based Claude Enterprise plans, meaning plans where usage is charged separately from the seat fee, share the same seat pricing whether they are self-serve or sales-assisted. As for the payment schedule, the price is expressed per user per month, but seats are billed annually. The monthly figure is the unit for working out the cost, while the charge itself covers the year. Where the two plan types do differ is in how and when usage is billed.